**Q: Checking my switch statement: the code execution tool's result errors in the Claude Messages API come in only four codes, yes?**

Correct. The `CodeExecutionToolResultErrorCode` type has exactly four possible values:

- `"invalid_tool_input"`
- `"unavailable"`
- `"too_many_requests"`
- `"execution_time_exceeded"`

If the same switch also handles bash code execution results, it needs one more case. The separate `BashCodeExecutionToolResultErrorCode` type lists these same four values plus `"output_file_too_large"`, for five in total. That fifth value is not part of `CodeExecutionToolResultErrorCode`.